**Stripe in the year-end mode of tax-season-organizer**

Tax-season-organizer, one of the skills in Anthropic's Small Business plugin, reads Stripe in its year-end mode, which covers contractor payments for US 1099 preparation. It directs Claude to pull all transfers to external accounts, meaning payouts to contractors, and to exclude Stripe payouts to the business's own bank account. The key fields are the recipient's name or ID, the total transferred to each recipient for the year, and the payment description or metadata, which is used to confirm that the payments were for services.